**Regenerating transcripts afterwards to save disk**

*For our Claude app eval I store only grades. If someone wants to read a case, I call the app again with the same input and show that output. Good enough?*

No. That second output comes from a different model call than the one that was graded, so the reader isn't seeing what earned the score. Each case needs four things saved together: the full transcript, `usage`, cost and grade, all from the same model call.

The file layout is flexible. If you have a results format you like, keep it; `.claude/hillclimb/<flow>/baseline/` is only the default for a fresh start. The requirement on what each case carries applies under any layout.